**Three MCP servers on one tunnel: how many connectors?**

Three are needed, because a Claude Enterprise tunnel requires one custom connector in claude.ai per MCP server. Each address is assembled the same way: take the name of the server's route, follow it with the tunnel domain copied from the tunnel's page, and finish with the path the server uses. A route called `docs` with the path `/mcp` yields a connector URL like `https://docs.abc123.tunnel.anthropic.com/mcp`.